The dashboard for a podcast production service should show a tidy progress feed: the transcript editor started, the show-notes writer finished, an agent needs approval to use a tool. The developer plans to watch every helper agent separately and merge the results by hand.

Claude Managed Agents (beta) provides that overview in one place. The session-level event stream is considered the primary thread, and it carries a condensed view of activity across all threads in the session:

```
/v1/sessions/{session_id}/events/stream
```

For subagents, the helpers that the primary thread's agent delegates to, this stream shows the start and end of their work, plus blocking events such as tool permission requests. That covers the progress feed. The stream doesn't carry a subagent's full activity, so when a producer asks what the show-notes writer did step by step, the developer examines that agent's own session thread.